The Inference hooks system, which sends a Claude Enterprise organization's governed requests to its AI security server for verdicts, keeps no copy of prompt or response content. It stores only the hook configuration and metadata about hook activity, such as verdicts, timestamps and request identifiers. Storage by the Claude product in use is separate: that product retains prompts and responses under its own data retention rules, with hooks on or off. A message that a hook blocks on claude.ai, for example, stays in the conversation.